**Q: What did handling a community report look like at Prosper Global before Claude, and where did it break down?**

Each report to CARM, Prosper Global's Community Accountability Reporting Mechanism, passed through six steps done by staff. Someone had to transcribe it, translate it, read it, decide which theme it belonged to, grade its severity against the organization's guidance, and route it for action.

The Claude for Nonprofits case study names three places where the strain showed. Volume was one: teams had more feedback than they could process quickly. Language was another, because local dialects were hard to translate and respond to. The third was consistency, since two people could grade the same case differently. The cost was staff time and delay.